**Claude API spans reach our tracing backend, but as separate traces. And for some requests there are no spans at all. What controls this?**

Separate traces are the default. To nest API spans under your application's spans, pass trace context along: the Claude API reads it from the W3C `traceparent` header on each request.

That header also carries a sampled flag, which is a likely reason for the gaps. When the flag is off, the API emits neither the request's span nor any span beneath it. If you're already sending `traceparent`, check the flag's value on the requests that are missing from your OpenTelemetry destination.